Understanding large amounts of code context without missing key information was, in Anthropic's case study on Sourcegraph, why the AI coding assistant Cody could give developers even better results. The case study attributed that ability to the "near-perfect recall accuracy" of one of the Claude 3 models available in Cody, namely Claude 3 Opus.